A plant general manager has two questions before his team adopts an assisted quoting process. When an estimator says yes, what exactly has been approved? And does the sales summary put anything into the company's systems?

The `rfq-to-quote` skill in Anthropic's Claude for Manufacturing plugin, which has four approval gates between inquiry and quote, points Claude to a shared file for each question. At every gate, Claude loads `shared/approval-gates.md`, which sets out what a yes covers and how to say where the chain stopped. One example of that limited scope: a yes at Gate 3 covers one drawing revision, and a new revision needs a new Gate 3.

For the Sales command-center page, which shows commercial performance for the period, Claude loads `shared/command-center.md`. That file explains why the page is never a write: it is an artifact the user places, and nothing is written to a system.